Once in a while, a genealogy research assistant on Claude Fable 5.2 is billed for storing a whole family file again, even though it checks in every few minutes to prevent that. The logs show a timeout just before each spike.

Those check-ins are keep-alive requests, `max_tokens: 0` calls that refresh the 5-minute prompt cache holding the prompt's unchanged prefix. Losing one can let the cache expire. Anthropic saw this on Claude Fable 5.2: its test client waited 30 seconds and did not retry, and it gave up on 3 of 886 keep-alive requests, all in sessions with 45-minute pauses. Each time, the cache expired and the next keep-alive wrote the prefix again.

Counting the two affected sessions raised the keep-alive mean from $0.65 to $0.73 USD per 5-issue session, $0.20 USD above the 1-hour cache. For pauses that long, the 1-hour cache was cheaper either way.